**Q: How do I write `mcpServers` entries for the egress policy of the Claude Enterprise MCP tunnel Helm chart? And is there a catch when adding the first one?**

An entry under `networkPolicy.egress.mcpServers` takes one of two shapes: labels with a namespace and a port, or a CIDR with a port.

```yaml
networkPolicy:
  egress:
    enabled: true
    mcpServers:
      - {labels: {app: docs-mcp}, namespace: docs, port: 8080}
      - {cidr: 10.0.12.7/32, port: 9000}
```

The catch concerns the release's own namespace. A default rule allows pods there, and that rule ends as soon as the list has its first entry. From then on, list all of your MCP servers, including any that share the release's namespace.